A command-line tool in Python can report Claude's current work and then its answer by checking `event.type` on each streamed event: `event.thinking` is printed for `"thinking"`, and `event.text` for `"text"`.

```python
import anthropic

client = anthropic.Anthropic()

with client.beta.messages.stream(
    model="claude-opus-5-6",
    max_tokens=16000,
    betas=["thinking-display-titles-2026-12-01"],
    thinking={"type": "adaptive", "display": "titles"},
    messages=[{"role": "user", "content": "Design a retry strategy for a job queue."}],
) as stream:
    for event in stream:
        if event.type == "thinking":
            print(event.thinking, end="", flush=True)
        elif event.type == "text":
            print(event.text, end="", flush=True)
```

Because the request to Claude Opus 5.6 includes the beta and `"display": "titles"`, the thinking events carry thinking titles, the Messages API's beta status lines.